**The Windows storage path and its account segment**

The Claude Office add-in's storage path on Windows has the signed-in Office account built into it, as documented in the claude-for-msft-365-install plugin's export-data guide:

```
%LOCALAPPDATA%\Microsoft\Office\16.0\Wef\webview2\<account>\2\[n]\EBWebView\
```

The `<account>` segment is a GUID with a suffix that identifies the kind of account. A GUID ending in `_ADAL` marks a work or school account, while one ending in `_LiveId` marks a personal Microsoft account.